**Q: Our designers use Claude Design a lot. I assumed everything called "Claude Design" is under our customer-managed key on Claude Enterprise. Is that right?**

Not entirely, because it depends on where the content lives. A customer-managed encryption key (CMEK) on Claude Enterprise encrypts artifact content in conversations and in the **Artifacts** tab. That includes Claude Design, Claude Slides, Claude Docs, Claude Data, Claude Motion, Claude Sheets, Claude Whiteboards and design systems, which are in beta.

The exception is the standalone Claude Design app at claude.ai/design. That app is retired, and its data might not be encrypted under your key. A design made in a conversation or kept in the **Artifacts** tab is covered, while work from the standalone app can't be assumed to be.